**Briefing: the FHIR developer skill in Claude for Healthcare**

*What it is.* Anthropic's GitHub repository anthropics/healthcare contains a skill named `fhir-developer-skill`, stored at `plugins/healthcare/skills/fhir-developer/SKILL.md`. It is a FHIR API development guide for building healthcare endpoints, and it ships as part of the Claude for Healthcare plugin.

*Status.* The plugin is experimental. It is provided as-is for evaluation against test/sandbox systems, it is not validated for clinical use, and it is not a medical device.

*When it applies.* The skill names four situations:

1. Creating FHIR REST endpoints for Patient, Observation, Encounter, Condition and MedicationRequest.
2. Validating FHIR resources and returning proper HTTP status codes and error responses.
3. Implementing SMART on FHIR authorization and OAuth scopes.
4. Working with Bundles, transactions, batch operations or search pagination.

*What it covers.* Its subject matter is FHIR R4 resource structures, required fields, value sets (fixed lists of allowed values, such as status codes, gender and intent), the coding systems LOINC, SNOMED, RxNorm and ICD-10, and error handling with the OperationOutcome resource.

*Two samples of the guidance.* For requests that succeed, the skill assigns `200 OK` to a read, update or search, `201 Created` to a create, which should include a `Location` header, and `204 No Content` to a delete. For Bundle work, it lists nine allowed values of `Bundle.type`: `document`, `message`, `transaction`, `transaction-response`, `batch`, `batch-response`, `history`, `searchset` and `collection`.